**Questions and answers: the 4D framework of AI Fluency**

**What is the 4D framework?**
It is a framework for collaborating with AI, taught at Claude Academy (academy.claude.com). Its four parts all begin with the letter D: Delegation, Description, Discernment, and Diligence.

**Which course teaches it?**
The course is called "AI Fluency: Framework and foundations". It uses the 4D framework to teach people how to collaborate with AI effectively, efficiently, ethically, and safely.

**Will the course go out of date when models or features change?**
The AI Fluency courses are meant to avoid that problem. Their subject is mindsets and mental models, which are intended to hold up even as models and features change.

**Are the four Ds the same as the four goals of the course?**
No, and the two lists of four are easy to mix up. Effective, efficient, ethical, and safe describe the kind of collaboration that the course aims for. Delegation, Description, Discernment, and Diligence are the parts of the framework that the course uses to teach it.

**Which Anthropic product suits someone who wants to collaborate with AI by talking things through?**
Claude fits that need, because it serves as a thinking partner in conversation. A person can bring it a problem to work through, a draft to pressure-test, or a dataset to make sense of. Claude Academy has learning material on Claude as a product, in addition to its AI Fluency courses.